While adapting the sales plugin for his team, Ali Kariuki opened its skill files expecting the tilde-prefixed tokens he had seen in other plugins from Anthropic's knowledge-work-plugins repository. He found ordinary phrases and worried that the skills were hard-wired to one vendor.

They aren't. Many plugins in that repository mark a type of tool with a `~~category` placeholder, for example `~~CRM` or `~~email`. The skills in Anthropic's sales plugin name the category in everyday language instead: "the CRM", "email", "the calendar", "call transcripts". Both styles point at a category of tool and leave the product open, so any connector in that category works. The plugin's `sales/CONNECTORS.md` includes a table that maps each category to the placeholder shared across plugins, so Ali can match "the CRM" to `~~CRM` when he compares plugins.